Eight designs in blue for a brand that is green: this is the example outcome when Claude finds a Canva template called "Square Post - Blue" and uses it for all feed posts without asking. The owner then has to fix colors or fonts by hand in Canva. Because, by the skill's account, Pro/Teams users lack brand-template API access, the remedy is to show candidate templates from the owner's Canva library and let the owner choose. The skill in question is social-content-engine, in Anthropic's small-business plugin.